**Troubleshooting: an async tool loop on the Claude Messages API mishandles a response**

An async tool is a slow tool that the application runs in the background. The application first answers the call with a running result and sends the final output later as a late result. Only some Claude models support async tools, and the SDK's tool runner doesn't support them, so the loop calls the Messages API directly.

*Symptom: one of Claude's tool calls gets no answer.* Check whether the loop assumes one call per response. With parallel tool use, a single response can contain several calls, and some of them can be async while the others are not. Go through every call and decide how to handle each one.

*Symptom: a fast tool is sent to the background.* A call that finishes right away needs no background work. Read its `tool_use` block, run the tool, and reply with a `tool_result` block. If the quick tool fails, answer it with a `failed` result and keep the loop running. In Python:

```python
{
    "type": "tool_result",
    "tool_use_id": tool_use_id,
    "content": "list_packages: the repository could not be read.",
    "status": "failed",
}
```

Here `tool_use_id` identifies the call being answered.

*Symptom: the loop ends before the task is done.* Look at the stop reason of the last response. Some stop reasons, such as `max_tokens` and `refusal`, end the loop early, and the application needs code that handles them. For `max_tokens`, raise the `max_tokens` value in the request and run the program again. When the loop stops, add any unsent final results to `messages`, stop the work that is still running, and end each running call with a `failed` result. Those results matter when the conversation is saved and sent again later.